**Wiping a finished client project, with an error at the end**

Marta, a freelance web designer, has delivered a site and wants Claude Code to forget the work: old conversations, remembered notes and typed prompts. She tries the cleanup and sees the words `Couldn't delete` followed by a few entries.

The command she ran is the right one. In Claude Code, `claude purge` deletes the local state held for one project: transcripts and auto memory, per-session `tasks/`, `debug/` and `file-history/` entries, matching lines in `history.jsonl`, and the project's entry in `~/.claude.json`.

```bash
claude purge ~/work/my-repo
```

It prints a deletion plan and asks for confirmation first. When it can't remove some items, it prints `Couldn't delete` and lists them, so Marta's purge is unfinished. Pasted images and session scratchpads live in Claude Code's temp directory and aren't removed by a purge. Before v2.1.288, the command was `claude project purge`.